# Decision guide: stream, shrink or set a timeout in the Anthropic TypeScript SDK

Three options exist once a non-streaming Messages request carries `max_tokens` greater than 21,333. At that size the Anthropic TypeScript SDK estimates a run time over 10 minutes, refuses to send the request, and throws an `AnthropicError`. Work through the questions below in order.

**Can the code stream?** If so, stream, which is the recommended fix. It comes in two styles:

| Need | Call |
|---|---|
| The whole message at the end | `client.messages.stream()`, then `finalMessage()` |
| Each event as it arrives, handled by your code | pass `stream: true` |

With `stream: true`, headers remain reachable. `.withResponse()` returns the raw `fetch()` `Response` together with `data`. Normally it reads and parses the body first, but for `stream: true` the `data` field is the unread stream, and for a file download it is the unread `Response`.

**Is a smaller output limit acceptable?** Setting `max_tokens` to 21,333 or less passes the check and lets the request stay non-streaming.

**Neither works?** Supply a `timeout`, in milliseconds. Any value, on the client or on the single request, disables the check. Reserve this for cases where streaming and lowering `max_tokens` are both impossible.

```typescript
await client.messages.create(
  {
    max_tokens: 25000,
    messages: [{ role: "user", content: "Hello, Claude" }],
    model: "claude-opus-5-6"
  },
  { timeout: 20 * 60 * 1000 }
);
```

A client constructed with `timeout` for some unrelated reason has the check turned off as well, since the size of the value makes no difference.